"Will last week's run still be there, and can we move this to another cloud?" asks the lead of a team that builds greenhouse irrigation software. Their agent reviews code from GitHub, and they like to reread its old conversations.

In Claude Managed Agents, a session is a stateful resource, and its transcript persists until someone deletes it. Last week's run therefore stays around unless the team removes it. Managed Agents is not eligible for zero data retention (ZDR); the single exception is self-hosted Managed Agents under Legacy ZDR.

On the cloud question, Managed Agents and its GitHub access are offered on three platforms: the Claude API, Claude Platform on AWS, and Claude Models on Google Cloud (Anthropic managed). The status is beta on all three, and the beta header is `managed-agents-2026-04-01`.